**Q: Only our own team reads internal messages, so I assume brand voice rules in the Brand Voice plugin don't cover them. Correct?**

Not correct. The before/after examples in Tribe AI's Brand Voice plugin state the key principle this way: "Internal comms can be less polished, but voice attributes still apply". Voice attributes are the traits of a brand's writing, such as Direct or Data-driven. What relaxes for an internal audience is the polish.

The internal Slack example in the brand-voice-enforcement skill, written for a fictional company, shows both halves. Its formality is LOW, with short sentences and "tag me", yet it is still Direct (it names specific changes), Data-driven (it gives differentiators with numbers) and Approachable (its tone is casual and helpful).